Pinned to `claude-opus-4-5-20251101`, a sewing-machine troubleshooting bot is about to gain the ability to read linked manuals. Its developer prefers to stay on a 4-series model but would like long manuals trimmed before they fill the context window.

Claude Platform's web fetch tool retrieves webpages and PDFs, and it supports six 4-series models: `claude-opus-4-8`, `claude-opus-4-7`, `claude-opus-4-6`, `claude-sonnet-4-6`, `claude-opus-4-5-20251101` and `claude-haiku-4-5-20251001`. The pinned model can therefore fetch the manuals.

Trimming is a separate matter. Dynamic filtering, in which Claude writes and runs code to keep only relevant fetched content, is available with Claude 4.6 and later models and Claude Mythos Preview. That excludes `claude-opus-4-5-20251101` and `claude-haiku-4-5-20251001`. To get filtering within the 4-series, the developer switches to `claude-opus-4-6`, `claude-sonnet-4-6`, `claude-opus-4-7` or `claude-opus-4-8` and uses `web_fetch_20260209` or a later version.